**`--tool` given more than once on `ant beta:agents create`**

`--tool` is repeatable: every occurrence appends one element to the request's array. The `ant` CLI for the Claude API treats `--event` and `--message` the same way. One call can therefore create an agent (a beta resource) with the built-in toolset as its first tool and a custom tool as its second.

```sh
ant beta:agents create \
  --name "Docs Agent" \
  --model '{id: claude-opus-5-6}' \
  --tool '{type: agent_toolset_20260401, default_config: {permission_policy: {type: auto}}, configs: [{name: web_fetch, enabled: false}, {name: web_search, enabled: false}]}' \
  --tool '{type: custom, name: search_docs, description: Search the docs, input_schema: {type: object, properties: {query: {type: string}}}}'
```